`response.content()` returns the content blocks of a `Message`, the Claude API response type in the Anthropic Java SDK. Streaming those blocks and applying `flatMap` with `block.text().stream()` keeps the text blocks and drops the rest. Calling `text()` on each remaining block gives the string to print.

```java
Message response = client.messages().create(params);
response.content().stream()
    .flatMap(block -> block.text().stream())
    .forEach(textBlock -> System.out.println(textBlock.text()));
```